The `wage-hour-qa` skill in Anthropic's claude-for-legal repository does not make classification decisions for borderline cases. When a question such as whether a role is exempt could go either way, this employment-legal plugin skill tells Claude to state the rule and flag the close call. The decision itself stays with a person, which the skill expresses in two words: "Human decides."